**Plugin marketplace clone ignores my personal git config. Why?**

To clone a git plugin marketplace, Claude Desktop on 3P (third-party inference) runs the `git` installed on the device, and that `git` reads git's system-level configuration, not the user's own. Settings that live only in your personal git configuration don't apply to the clone.

This matters behind a TLS-intercepting proxy, one that presents its own certificate authority. If you made git work with that proxy by changing only your user-level settings, the marketplace clone won't see those changes. Any git setting the clone depends on belongs in the system-level configuration.